Claude Haiku 5.5 has two price tiers on the Batch API, Claude's discounted service for asynchronous processing, and prompt length decides which one applies. For prompts up to 100,000 tokens, batch input costs $0.05 per million tokens and batch output costs $0.25. For prompts over 100,000 tokens, input rises to $0.25 per million tokens and output to $1.25.